**Questions and answers on "Building with Claude in Europe: Agent Fundamentals"**

*What does "in Europe" refer to in the webinar's title?*
The webinar, which Anthropic presents with Mesh-AI and offers on demand, explores real-world deployments among European customers. It draws insights from customer deployments across Europe under three headings: deployment patterns, regulatory considerations and measurable outcomes.

*Is regulation one of the subjects?*
Yes. Regulatory considerations are listed as part of the insights from European customer deployments, next to the patterns of deployment and the outcomes that can be measured.

*Does the webinar treat workflows and agents as the same thing?*
No. The difference between workflows and agents is the first item in the webinar's list of what viewers will learn. That item also names what makes truly agentic systems distinct from traditional automation.

*Is there any theory, or only engineering?*
Both are included. The philosophical foundations of "agency" appear among the topics. So do the technical fundamentals of agent development, which the webinar teaches by means of hands-on demos.

*How does it handle the quality of an agent?*
Viewers are offered practical approaches to two tasks: assessing agentic capabilities, and ensuring that their agents meet performance benchmarks. A separate topic is how to use Claude Agents in production.

*Who speaks?*
Adriaan Engelbrecht (Applied AI, Anthropic) and Steve Bryen (CTO, Mesh-AI) are the featured speakers.